**`searchIssues` and `issueSearch`**

`searchIssues` is the full-text issue search of the Linear GraphQL API. As listed in the linear-api skill's reference in anthropics/claude-tag-plugins, its arguments are `term`, `first`, `after`, `filter` and `includeComments`. A second field, `issueSearch`, is described there as an older search field with the same idea, and its listed arguments are `query`, `first` and `after`.

```graphql
searchIssues(term, first, after, filter, includeComments)
issueSearch(query, first, after)
```